To test a skill with Anthropic's skill-creator plugin (anthropics/claude-plugins-official), the skill's evals are defined in one JSON file kept inside the skill directory. Its top level carries only two things: a name that matches the skill's frontmatter, stored as `skill_name` (for example `"skill_name": "example-skill"`), and an array of evals stored as `evals`. The path of that file is `evals/evals.json`, and skill-creator's schema reference calls it `evals.json`.